Runtime expressiveness was chosen over language-neutral fixtures when the Model Context Protocol (MCP) project formalized its conformance testing. Tests are written as TypeScript scenarios made of checks, and each check exercises a requirement from the specification. That design is the scenario-and-checks model of SEP-2484, a Final Process proposal created on 2026-03-27. The option left behind was the golden-trace approach of SEP-1627, the proposal that SEP-2484 supersedes. One part of SEP-1627 stayed open: its protocol-debugger ideas were kept as future work rather than discarded.